**Making the Claude Cookbook Skills notebook pick up an API key**

Creating or editing `.env` should be followed by a restart of the Jupyter kernel. The October 2025 Claude Cookbook Skills notebook (Python) loads that file from the parent directory, where it must contain a line of the form `ANTHROPIC_API_KEY=sk-ant-api03-...`.

```python
load_dotenv(Path.cwd().parent / ".env")
API_KEY = os.getenv("ANTHROPIC_API_KEY")
```

The file's location, the key line and the restart are the three things to check when the notebook raises `ValueError: ANTHROPIC_API_KEY not found`.